**Q: A tester says the button at the very top of my MCP App does nothing on her phone. It works fine on my laptop. What's going on?**

It's probably sitting under Claude's mobile navigation bar, outside the safe area. The safe area is the region where the navigation bar and chat input don't obscure your MCP App and where the chat screen's content margins are respected. Users can't interact with anything rendered beyond it, and a button beneath the navigation bar is a typical case.

Move the interactive portion of the app inside the safe area. The pixel values in `hostContext.safeAreaInsets` (`top`, `right`, `bottom`, `left`) tell you how much room to leave, and you can apply them as padding on your root container.